**Question: The JSON means the same thing after I parse and re-encode it. Why would a Managed Agents webhook signature care?**

The signature is a MAC (message authentication code) over the bytes Anthropic sent, and it knows nothing about JSON meaning. Running the body through Flask's `.get_json()` or Express's `.json()` and serializing the result again changes those bytes, which breaks the MAC even though the data looks equal.

Hand the raw request body to the beta SDK method `client.beta.webhooks.unwrap()`. In Flask with the Python SDK, `request.get_data(as_text=True)` provides it:

```python
event = client.beta.webhooks.unwrap(
    request.get_data(as_text=True),
    headers=dict(request.headers),
)
```

You lose nothing by skipping the framework's parser, since `unwrap()` returns the parsed event. In Express, the same rule applies: the webhook route needs the original body.